In a controller for a greenhouse, Claude can open vents, start misters and adjust lights. The developer noticed that a single reply sometimes asked for several of these actions together. The hardware needs a fresh sensor reading after each action, so the code has been running the first request and discarding the others.

That behavior is the Claude API default: Claude may request multiple tool calls in one response. The `tool_choice` parameter, which controls when Claude uses tools, accepts a flag that limits this. Adding `"disable_parallel_tool_use": true` to any `tool_choice` value forces Claude to use at most one tool per response:

```json
"tool_choice": {"type": "auto", "disable_parallel_tool_use": true}
```

With `auto`, Claude still decides whether to act, so a reply holds either one tool call or none. The code that discarded extra requests is no longer needed.